**Reading or deleting one thread in Zoom Mail**

To work on one email thread through the Zoom Mail API, add its ID after the threads path:

```
/emails/mailboxes/{email}/threads/{threadId}
```

Sending `GET` to this address, relative to `https://api.zoom.us/v2`, fetches the thread, while sending `DELETE` deletes it. The endpoint inventory in the Zoom plugin's rest-api skill, found in the GitHub repository anthropics/knowledge-work-plugins, names the retrieval operation `get_email_thread` and the deletion operation `delete_email_thread`.